A coding agent that works autonomously for several hours, a large-scale refactor, a complex systems engineering project, a vision-heavy workflow, and computer use all count as complex agentic coding or enterprise work. The Claude Platform model to consider first for them is Claude Opus 5.6 (`claude-opus-5-6`). Designed for knowledge work and long-running agentic coding, it is also where most workloads begin.